The sandbox values files of the running release are where a Kubernetes deployment of self-hosted Claude Managed Agents gets its idle cleanup limit back. Set `dispatcher.retentionDays` to the values that you recorded, then apply them from that release's archive, once for each environment:

```bash
helm upgrade cma kubernetes/chart --namespace cma -f cma-values.yaml --wait
```

Substitute each environment's Helm release name, namespace, and values file. Copy needed files beforehand, since idle cleanup can delete the `/workspace` files of sessions past the limit within minutes.